**`org_workspace_policy_updated`**

`org_workspace_policy_updated` is an activity type in Anthropic's Compliance API, listed by `GET /v1/compliance/activities`; its object is named `OrgWorkspacePolicyUpdated`. It records that an organization updated its Workspace Policy. Four members describe that policy as it stands after the update: `external_key`, `human_review`, `safeguards_storage` and `transcripts_storage`. A given member is included only when the organization is enabled for it, so a record does not necessarily contain all four.